**`sandbox.credentials` from parent settings: `deny` and `envVars` entries**

`sandbox.credentials` entries that arrive through parent settings, meaning settings passed by the app that launches Claude Code, are forwarded in stripped form. A `deny` entry retains just its `path` or `name` along with the mode. An `envVars` entry with `mode: mask` is dropped and never forwarded. As a result, a host such as Claude Desktop, an Agent SDK application, or an IDE extension has `deny` as its sole way of restricting anything through `envVars` entries.